Long conversations eventually need their early messages summarized, and an application that returns Claude's thinking blocks may want the reasoning in its most recent turns to survive that swap. Claude Platform addresses this through the Messages API: when the API itself writes the summary, a model that checks earlier thinking against its conversation can still accept the thinking in the kept turns. This capability is compaction and preserved thinking. Its status is beta, and it does not cover every Claude model, only a selected set.